Late in a testing cycle, a QA engineer finds a bug in the checkout flow. Before filing it, she wants to see what her team has already logged in DevRev, and afterward she may need to amend the record. She asks which of these steps Claude can carry out through the DevRev plugin from the Claude marketplace.

The plugin provides four tools for issues:

- `list_issues` lists issues.
- `get_issue` retrieves an issue.
- `create_issue` creates one.
- `update_issue` changes an existing one.

Her workflow maps onto them in order. The existing issues can be listed with `list_issues`, a likely duplicate can be opened with `get_issue`, and a new bug can be filed with `create_issue`. If she learns more the next day, `update_issue` is the tool for revising the record. Issues are the only record type in the plugin's tool list with create, update, get and list tools together.